**`SameSite=Strict` session cookies and Claude's request**

`SameSite=Strict` on your session cookie is one thing to fix when Claude's request has disappeared by the time a person comes back to your server during sign-up from your connector (beta). Switch the cookie to `SameSite=Lax`. A second cause is a server that resets the session at login. In that design, copy Claude's request over so that the new session still has it.